Calendar permission in Claude for Android applies to reading. Claude needs the user's permission to read the calendar and view events, as it must when answering "What meetings do I have tomorrow?" Writing is different: Claude can write to the calendar or draft calendar events using just the system UI, and that path requires no permissions. Whether an existing event can be edited depends on the user's ownership of that event.